Requests to an agent rarely all call for the same amount of thinking. On the Claude API, a developer can leave that judgment to Claude, which then settles the thinking depth request by request and chooses when thinking happens, with no token budget for the developer to configure. The feature that does this, on models that support it, is adaptive thinking, and it is requested with `thinking: {type: "adaptive"}`.